**Telling approval requests from questions in the Claude Agent SDK**

Clarifying questions and tool approval requests arrive at the same `canUseTool` callback (`can_use_tool` in Python), so an application needs a way to sort them, and it does so by inspecting the tool name. When Claude wants to ask the user something, the name is `"AskUserQuestion"`. When Claude has attempted a call that earlier permission checks left undecided, the callback sees the name of that tool, for example `"Write"` or `"Bash"`.